# Design note: ownership and limits for MCP tunnels

This note sets out who is responsible for what when an organization adopts MCP tunnels on Claude Platform, currently in research preview. A tunnel routes agent traffic to MCP servers in a private network by way of a tunnel stack deployed in that network.

**Servers stay with the teams that run them.** Hosting is not part of what a tunnel provides. The MCP servers must already be up in the private network, and operating them remains the organization's task.

**Changes in the Claude Console belong to admins.** Four kinds of operation require the organization's admin role: creating tunnels, archiving them, rotating the tunnel token and managing certificates. Developers have read access to the **MCP tunnels** page and to each tunnel's details, which is enough to look things up but not to modify them. A rollout plan should therefore name an admin for these steps.

**Keys stay local and need an owner.** Under programmatic access, the mode in which the stack authenticates through Workload Identity Federation, the stack creates both the CA and the server certificate inside the organization's environment. The only item registered with Anthropic is the public certificate of the CA, and the private key does not leave. Two duties are left to the organization: keeping the private keys secure, and renewing the server certificate ahead of its expiry date. Each duty should be assigned to a specific team.

**Tunnels are a shared allowance.** The ceiling is 10 active tunnels, and it applies per organization. One tunnel can serve one or more MCP servers, so a plan that gives every server its own tunnel spends the allowance faster than a plan that places several servers behind one tunnel.